**Briefing for administrators: Claude Cowork on Team and Enterprise plans**

*Subject.* Claude Cowork is Anthropic's capability for completing multi-step tasks in the files and tools a user chooses. Both of the organizational plans described here include it.

*Team.* Standard and premium seats alike come with Cowork and the Slack plugin. The plan is listed at $20 per seat per month and serves teams of 2 to 150. Seat management is self-serve, and extra usage at API rates is part of the plan. The price excludes applicable tax, usage limits apply, and price and plans are subject to change at Anthropic's discretion.

*Enterprise.* Cowork is part of the Enterprise plan, where four administrative resources are available: admin controls, usage analytics, the Analytics API and OpenTelemetry observability.

*Switching Cowork off or limiting it.* An admin can toggle Cowork off for the organization at any time, and the control is in Admin Settings. Where different teams should have different access, role-based access controls manage who can use Cowork.

*A default that differs between the plans.* A user can start a Cowork task from a phone, and Claude continues in the cloud even with the laptop closed, leaving the user free to check in, redirect the task or review the result from anywhere. Team plans have this automatically, as do Pro, Max and Ultra. For Enterprise plans it is an opt-in.